OpenTelemetry export sends events to an organization's own monitoring tools, and it remains available when the HIPAA configuration is applied to Claude Code (local mode) and Cowork (local mode) on Claude Enterprise. Anthropic's Business Associate Agreement (BAA) does not cover it, and the exported data is the organization's responsibility. By default, Cowork events include session content, and the organization can choose to leave that content out.